# Decision Guide: What to Fix First After an `/seo-audit`

An audit from the `/seo-audit` skill in Anthropic's marketing plugin (anthropics/knowledge-work-plugins on GitHub) rates its findings on several scales. Four questions use those scales to order the work.

**How much harm is an on-page issue doing?** The on-page issues table lists page, issue, severity, and recommended fix. Read the severity:

- Critical: it is directly hurting rankings or preventing indexation.
- High: it significantly affects SEO performance.
- Medium: it violates a best practice, with moderate impact.
- Low: it is a minor optimization opportunity.

**How long will new content take?** Every content gap recommendation names the topic or keyword to target, explains why it matters (search demand, competitor coverage, funnel stage), recommends a format, and assigns a high, medium, or low priority. Its effort estimate is a quick win at 1-2 hours, moderate at half a day, or substantial at multiple days.

**Does it belong to this week or this quarter?** The action plan has two categories. Quick Wins take under 2 hours, have immediate impact, and are for this week; fixing title tags, adding meta descriptions, fixing broken links, and adding alt text are the examples. Strategic Investments need more effort, drive long-term growth, and are planned for this quarter, such as a topic cluster, a pillar page, a link-building campaign, or an overhaul of site structure.

**Is anything in the way?** Each action item states concretely what to do, its expected impact (high, medium, or low), an effort estimate, and any dependencies.